**Q: Ran `ant apply` for Claude Managed Agents and then closed the terminal. Where are my agent and environment IDs?**

They are in `claude-lock.json`. When the `ant` CLI syncs your agent and environment files to the platform, it records the resulting IDs in that lockfile. Entries are keyed by the path that the plan printed, so an agent defined in `agents/support.md` is found at `resources["./agents/support.md"].id`.

Leave the lockfile next to the definition files, and commit both if you work in a repo. Without it, the next `ant apply` creates duplicates. Copy the IDs that your runtime code needs into the application's own config or environment variables once, so that the running app does not depend on the lockfile.